**Prefix on three providers, whole key vault on Azure**

How far should a self-hosted Claude Managed Agents server reach into a secret manager? It should work through one identity, limited to the prefix set aside for it. On Azure Key Vault a prefix can't be the boundary, because the scope of an Azure role is the whole key vault. The way around that is to dedicate a key vault to the deployment, one with Azure role-based access control. For Azure and for the other three secret managers, the file to start from is in the archive's `iam/` directory.